**Q: How does a nonconformance report from the claude-for-manufacturing plugin record what the inspector actually saw and measured?**

The plugin's NCR contract groups this under the finding. Four fields are required: `condition_found`, a string with the observed condition; `is_subjective`, a boolean; `qty_found`, a number or null; and `uom`, the unit of measure that is paired with the quantity.

Measured values go in `measurements`, a list of objects. Each entry holds characteristic, measured, nominal, tolerance, uom, gage and source_ref, so a measured value sits beside its nominal, its tolerance and the gage. Unlike the four fields above, `measurements` is marked "Degrades" rather than "Required".